# Review quiz: behavior that shifted in Claude Code 2.1.261 and 2.1.265

**1. How large can a tool result saved to disk become?**
Claude Code 2.1.265 (September 8, 2026) set the cap at 1 GB. When a saved file was cut short, the preview shown in the conversation reported the truncation.

**2. After how long does the VS Code extension archive an idle session by default?**
The default is 14 days, under the "Archive inactive sessions" setting from 2.1.265. Manual archiving came earlier: 2.1.261 (September 4, 2026) added "Archive session" to the right-click menu of the session list.

**3. A plugin's marketplace entry and its `plugin.json` disagree on display metadata. Which one does `claude plugin details` show?**
It shows the marketplace entry. Version 2.1.265 gave that entry priority there and on the Installed tab, and used `plugin.json` to fill in anything missing.

**4. In auto mode, Claude builds a link that encodes a diagram's content in a public renderer's URL. Is it approved automatically?**
It is auto-approved only if the user asked for it. From 2.1.261, auto mode regarded that kind of link as an upload to the renderer's site.

**5. Does wrapping `rm -rf` in a double-quoted `sh -c` script avoid the dangerous-`rm` safety prompt?**
It does not. The 2.1.261 release taught the prompt to catch `rm -rf` in those scripts, and also when it targets positional parameters.